Many multi-select filters in a TRES Finance ledger link, such as `assets` or `internalAccounts`, need exact IDs that a user's plain-English request may not contain. Guessing such an ID is ruled out. Claude is instead told to run a lookup before building the link, sending a query to the BFF by way of the `execute` MCP tool. This lookup-first requirement is written into tres-ledger-link, a skill in the TRES Finance plugin for Claude Code.